A pull request that arrives with tests and implementation together is easier to trust, because you can see that the tests pass. Getting one costs extra run time compared with a simple edit, but none of that time requires your attention, as the work finishes in the background. That is the trade you make when you assign a test-driven development task, with tests written before the code, to a cloud session in Claude Code.